To embed Zoom meetings in an app, the recommended setup is "General App + Meeting SDK embed". Embedding Contact Center calls for "General App + Contact Center SDK embed", and embedding Phone calls for "General App + Phone SDK embed". In all three cases the Zoom Marketplace app type stays the same and the SDK changes. These pairings come from the decision guide in the Zoom plugin for Claude's App Types reference.